Ingrid attends a recurring call for the Model Context Protocol (MCP) project that tends to wander from its plan. She keeps her own private notes, since no shared record goes out afterwards, and she has a nagging question about whether one exchange touched on competition law.

The MCP Antitrust Policy sets duties for all Project Meetings, meaning project-related or sponsored meetings, conference calls and other forums. Participants must adhere to prepared agendas. They must insist that meeting minutes be prepared and distributed to all participants, and that those minutes accurately reflect what took place. They must also consult their own counsel on all antitrust questions related to the meetings. For Ingrid, private notes do not meet this duty: she sticks to the agenda, insists on accurate minutes for everyone, and takes her question to her counsel.